A BI director sees her analytics agent scoring 92% on its prepared test questions and must decide whether that is good enough, and what a perfect score would let her promise executives.

Anthropic's data team sets the target higher: offline eval accuracy should be ~100%. It adds a second condition, that every correct answer should also be hitting the semantic layer if the company has one. The semantic layer is the compiled set of metric and dimension definitions, which returns the same number that every other surface produces. The team also cautions against overreading the score. Reaching ~100% doesn't mean the system won't produce a wrong answer. It means only that there are no obvious gaps, and even that assumes proper eval coverage.